The value of `CLAUDE_CODE_PROCESS_WRAPPER` or `processWrapper`, which tells Claude Code which launcher script to start its own processes through, is an argument list and not a shell command. Claude Code performs no variable expansion or globbing on it. An unquoted operator such as `;`, `|`, `&`, or `$(` is rejected as a configuration error rather than reinterpreted. The variable requires v2.1.208 or later and is ignored on Windows, and the setting requires v2.1.210 or later.